**How far does it reach? Coverage of three read-side features on the Claude Platform**

A tool that observes a system is useful only when its builder knows what it covers. Each feature below came with a statement of reach in July 2026.

**A thread stream reaches one thread.** Event deltas preview text while the model is still generating it. Claude Managed Agents offered them on the session-level stream first, and on July 22, 2026 session thread streams gained them too. The thread endpoint accepted the same `event_deltas[]` query parameter:

```
GET /v1/sessions/{session_id}/threads/{thread_id}/stream
```

This lets an interface show a subagent's text as it forms. A connection previews only the thread it is reading, so a screen that previews three subagent threads reads three thread streams.

**An audit scope reaches every user-management read.** User management for Claude Enterprise (claude.ai) organizations entered beta in the Admin API on July 14, 2026. An Admin API key holding the `read:org_audit` scope could call every user-management `GET` endpoint. The scope did not change the header rule: group and custom-role requests required `anthropic-beta: ce-user-management-2026-07-13`, and member and invite requests took no beta header.

**A preservation event reaches both kinds of initiator.** Access Transparency writes `cmek_preserve` events for CMEK content preservation. The documentation update of July 10, 2026 clarified that such an event is written for a preservation started by a human reviewer and equally for one started by an automated safety pipeline. The presence of an event therefore does not show that a person initiated it. The update also added a filter example, an example event payload, and two preservation reason codes, `csae_report` and `policy_violation_investigation`.